**Design note: which Claude Managed Agents events feed an observability dashboard**

A dashboard for Claude Managed Agents (beta) sessions can draw on three kinds of boundary events.

*Model calls.* Span events are observability markers placed around activity so that time and usage can be tracked. An inference call opens with `span.model_request_start` and closes with `span.model_request_end`. The closing event has token counts in `model_usage`, which the Java and PHP SDKs name `modelUsage` and the C# and Go SDKs name `ModelUsage`. The token panel reads from this field.

*Outcome evaluation.* An outcome is a goal, defined with `user.define_outcome`, that the agent works toward. Its evaluation has three span events: `span.outcome_evaluation_start` at the beginning, `span.outcome_evaluation_ongoing` as a heartbeat during the evaluation, and `span.outcome_evaluation_end` when a cycle completes. The panel should stay open on a `needs_revision` result, because a further cycle is coming. It closes on any terminal result: `satisfied`, `max_iterations_reached`, `failed` or `interrupted`.

*Workflow phases.* If the session's agent has dynamic workflows turned on, the session's stream also delivers seven `workflow_run.*` types, with the suffixes `created`, `status_running`, `status_idle`, `status_ended`, `error`, `phase_started` and `phase_ended`. All include `workflow_run_id` (`workflowRunId` in Java, `workflowRunID` in PHP, `WorkflowRunID` in C# and Go), so the dashboard groups by it. For the phase panel, `workflow_run.phase_started` marks entry and `workflow_run.phase_ended` marks exit. Both have `workflow_run_phase_id`, and only the exit event adds `phase_started_id`.